Wen is a graduate student with a folder of interview transcripts and an AWS account from her lab. She writes Python daily and wants to reach Claude from a notebook, but she isn't sure which library connects to it on AWS.

For Claude on Amazon Bedrock, the Python library is boto3. She installs it first:

```
pip install boto3
```

Next she creates a client for the Bedrock runtime service. The service name is the string `"bedrock-runtime"`, and `region_name` sets the AWS region she connects to:

```python
import boto3

client = boto3.client("bedrock-runtime", region_name="us-west-2")
```

This client is the object that later sends her messages to the model. It needs AWS credentials to sign requests, so Wen sets those up beforehand, for instance with `aws configure`; otherwise the first request ends in `NoCredentialsError`. Her choice of region also matters, since some models are missing from some regions.